**Q: I'm just a regular user, and IT says our Claude Enterprise seats are being migrated. I've got months of chats and several projects in there. Am I going to lose them?**

Your data is preserved. The move from Standard and Premium seats to the Claude Enterprise seat keeps conversations, projects, memories and uploaded files, and it makes no change to active Claude Code sessions. You will notice a disruption during the transition, when Claude is unavailable while Anthropic migrates your organization, and you need to log out and back in afterward. Beyond that, the seat type label in your profile may read "Claude Enterprise" instead of "Standard" or "Premium". There are no other visible changes to your Claude.ai experience.